**Worked example: asking about a layout bug in the Claude Code VS Code extension**

Mira is fixing a misaligned button in a TypeScript project on Windows. She discussed the same component with Claude yesterday, so she begins by clicking the Claude icon in the Activity Bar. That opens the sessions list, which holds past and running conversations for the folder she has open. The **Session history** button would also have let her find the earlier conversation. She keeps her chat panel, the area that displays the conversation, in a sidebar, though an editor tab is also possible.

The suspect code is in lines 5 to 10 of `app.ts`. She selects those lines in the editor and presses `Alt+K`. On a Mac the shortcut is `Option+K`. The extension inserts a reference:

```
@app.ts#5-10
```

She has a screenshot of the misaligned button on her clipboard and pastes it into the prompt box at the bottom of the chat panel. Had she wanted to attach a saved file, she could have clicked the **+** button and chosen **Attach file**.

While composing, she highlights an unrelated function to reread it, and the prompt box shows a count of the selected lines. That function has nothing to do with the bug, so she clicks the **X** next to the count, which removes that selection from her message. The count will reappear the next time she selects different text.

Her question takes two paragraphs. She separates them with `Shift+Enter`, which adds a new line, and presses `Enter` to send.